For a coding assistant that fixes build scripts, a developer wrote his own shell-command tool and his own file-editing tool. They work, but he is looking for more dependable calls and better recovery after a command fails.

The Claude API offers `bash` and `text_editor` for these jobs. They are Anthropic-schema tools: Anthropic publishes the schema and the application handles execution. The reason to prefer them is that the schemas are trained-in. Claude has been optimized on thousands of successful trajectories using those exact tool signatures, so it calls them more reliably and recovers from errors more gracefully than with a custom tool doing the same thing.

He swaps his two definitions for `bash` and `text_editor`. The execution pattern stays the same: receive a `tool_use` block, run the operation in his code, and return a `tool_result` block.